**Q: I set `allowedEgressHosts` in Claude Desktop. Is network access from a fresh SSH server locked down automatically?**

Not necessarily. In a Claude Desktop SSH remote session, `allowedEgressHosts`, the network access setting, does reach the host, where it arrives as Claude Code managed settings. Enforcing it is the job of a sandbox, though. The network and filesystem sandbox that `allowedEgressHosts` and `allowedWorkspaceFolders` produce needs Claude Code's sandbox dependencies on the host. On a fresh server that lacks them, commands run unsandboxed, unless you as the administrator refuse such sessions. Install the dependencies on the host, or refuse sessions on hosts without them.